The NVIDIA OpenShell gateway chooses its own compute driver when none is set: it tries Kubernetes, then Podman, then Docker. It treats `KUBERNETES_SERVICE_HOST` in its environment as a sign to use Kubernetes. On a host that is itself a Kubernetes pod, such as a cloud dev environment or a CI runner, the gateway log shows `Using compute driver driver=kubernetes` and then `sandboxes.agents.x-k8s.io is forbidden`. The claude-quickstarts runbook for the `openshell/` demo says to pin the driver in `gateway.toml` and restart the gateway:

```toml
[openshell.gateway]
compute_driver = "docker"
```

Setting `OPENSHELL_COMPUTE_DRIVER=docker` in the gateway's environment is the alternative.